**Discovering model capabilities as a Claude Code SDK consumer**

An SDK consumer that needs to find out what a model is capable of can read it from model info, following a change in Claude Code 2.1.49 on February 19, 2026. That version extended SDK model info with three fields, two concerning effort and one concerning adaptive thinking. Their names are `supportsEffort`, `supportedEffortLevels` and `supportsAdaptiveThinking`.